**Q: My guess is that a nonprofit and a contractor get ruled out of opportunities for different reasons in grant-rfp-writer's go/no-go check. True?**

True. The go/no-go is the decision on whether to pursue an opportunity, and the grant-rfp-writer skill in Anthropic's Small Business plugin says it differs sharply between the two types. A nonprofit's hard stops are usually eligibility and geography. For a contractor, they are usually past performance thresholds and bonding. The skill therefore says to build the organization profile knowing which type the organization is, because the type determines which checks kill a bid fastest.